**The use case form for Anthropic models on Amazon Bedrock**

The use case form is a required submission before you invoke an Anthropic model on Amazon Bedrock for the first time, including through Claude Code. It is submitted once per AWS account. To complete it:

1. Make sure you have the right IAM permissions.
2. Go to the Amazon Bedrock console at https://console.aws.amazon.com/bedrock/.
3. Select an Anthropic model from the **Model catalog**.
4. Fill in the form.

Access is granted immediately after submission.